An engineer onboarding a new team for a genealogy research assistant has seen configurations with two provider blocks and asks whether hers needs both. Her file only creates the team's workspace, service account, federation issuer, and federation rule.

It needs just one. With the Anthropic Terraform provider for the Claude API, those resources can use the default provider block after `ant auth login --profile admin --scope org:admin`. A second, aliased block is required only if the configuration also manages Managed Agents resources in a workspace that already exists. Then the default block uses a workspace login, and each organization resource sets `provider = anthropic.admin` to use this block, which can't set `workspace_id`:

```hcl
provider "anthropic" {
  alias           = "admin"
  organization_id = var.organization_id
  profile         = "admin"
}
```

Managed Agents resources in a workspace that Terraform itself creates call for two separate configurations.